**Q: My Python app gets a response from the Claude API, and I want customers to see just Claude's answer, none of the other stuff. How do I pull that out?**

Loop over `response.content`, which is Claude's whole reply, and pick out the text blocks:

```python
for block in response.content:
    if block.type == "text":
        print(block.text)
```

A reply comes in pieces called blocks. Text blocks contain the answer, while thinking blocks contain Claude's thinking before the answer, and the `block.type == "text"` check lets only the first kind through.

Use this filter for display only. In the conversation history that your app sends back with the next message, save every block exactly as Claude sent it, even blocks that look empty, so Claude can build on its earlier thinking.